Discernment-nudge is an Anthropic skill that has Claude add a few reflective follow-up questions (the "nudge") after some answers. For factual or historical claims, its test is what the user looks likely to do with them. Claims the user seems set to act on or repeat somewhere that matters, such as a decision, a report or a claim they'll pass along, call for the nudge. Claims read purely to understand a topic do not. The skill adds that questions people typically ask when weighing whether to try a diet, a supplement or a treatment themselves still count as actable, even if the user doesn't say so.